**We aren't ready to leave chart 2 for our MCP tunnel. Our install is named `corp-tunnel`, so which chart address avoids the "this is chart 3.x" error?**

Use the chart address with `mcp-tunnel`, whatever your install is named. Also leave `tunnel.connectTokenSecret` out of your values. Those two steps keep a Claude Enterprise MCP tunnel's Helm install on chart 2.

The full setup error reads `this release runs chart 2.x, and this is chart 3.x`. Chart 3 is the one with `tunnel` in the chart address, while chart 2 has `mcp-tunnel`. When you decide to move to chart 3, follow the upgrade from research preview and use a new `values.yaml`.